**Q: Could someone show a complete federation rule that lets one Azure managed identity call the Claude API?**

This Workload Identity Federation rule assumes v2.0 Microsoft Entra tokens:

```json
{
  "name": "azure-inference-worker",
  "issuer_id": "fdis_...",
  "match": {
    "audience": "<APP_ID>",
    "claims": {
      "oid": "<object ID>",
      "tid": "<TENANT_ID>"
    }
  },
  "target": {
    "type": "service_account",
    "service_account_id": "svac_..."
  },
  "workspace_id": "wrkspc_...",
  "oauth_scope": "workspace:developer",
  "token_lifetime_seconds": 600
}
```

Replace `<APP_ID>` with the client ID of the app registration that represents the Claude API audience. Set `oid` to the managed identity's object ID and `tid` to your tenant ID. The `issuer_id`, `service_account_id` and `workspace_id` fields hold your Anthropic issuer, service account and workspace IDs. `token_lifetime_seconds` governs the Anthropic access token that the exchange returns.